**Q: I've sat through plenty of reviews where the "memo" was a scoring spreadsheet with one line on top. What standard does the trade-study-report skill set for its memo?**

The trade-study-report skill in the Claude for Manufacturing plugin says the decision memo "should read like something an engineer would put their name on." It is not meant to be a summary of the arithmetic. It states a recommendation, defends it with the evidence and the sensitivity finding (whether the result is stable or flips under another weighting), names what didn't make it and why, and is honest about what is still unresolved. The skill rejects the kind of memo you describe: one that reads like a printout of the scoring table "with a sentence bolted on top" has not done the job.